Carrying a prospect from first signal to signed contract without a person running each stage was the aim of a pilot under way at Cox Communications on June 29, 2026. The system creates ads and places them through Amazon Ads, gives every prospect a tailored landing page, and advances the opportunity by itself. Anthropic's case study describes it as an agentic go-to-market capability that Cox was building with its transformation partner, Accenture.